**Q: I'm not technical at all. Will I need to set up anything complicated to get Planday working with Claude?**

According to the Planday listing in the Claude marketplace, no. It says the early-access integration connects securely through your standard Planday login, the same one you already use for Planday, with zero configuration required. Once connected, you can manage scheduling, shifts and team absences by talking to Claude. The listing also says that every action follows the Planday permissions tied to that login, so you see through Claude only what you could normally see inside the Planday app.